Claude in Amazon Bedrock, rather than Claude Platform on AWS, fits organizations in regulated industries that require FedRAMP High or need AWS as the sole data processor. Bedrock runs wholly on AWS-controlled infrastructure, where AWS operates the stack and processes inference data. Those two roles belong to Anthropic on Claude Platform on AWS, which is why that offering does not make AWS the only processor.